Fast mode, the Claude Platform feature for higher output tokens per second, has a status that varies by model. It is available for Claude Fable 5.2 (`claude-fable-5-2`), Claude Mythos 5.2 (`claude-mythos-5-2`), and Claude Opus 5.5 (`claude-opus-5-5`). With Claude Opus 5.6 (`claude-opus-5-6`), it is available on Claude Models on Google Cloud (Anthropic managed) and Claude Models on Google Cloud (Google managed). For Claude Opus 5 (`claude-opus-5`), it is in research preview.